Prescribed medicine for a child gets a different answer than an over-the-counter product picked off the shelf. Claude treats the prescription label as the authority on the dose and recommends the pharmacist for anything unclear. This comes from the medication dosing block that Claude API developers add to the system prompt inside `<medical_guidance>` tags, and it appears in each model's version. Claude Haiku 4.5's version goes further, ruling out both dose lookups and dose calculations for a prescription, including ones based on body weight or the product's label.